**Do I need to write my own MCP server for timezone conversion?**

*My team is spread across several continents, and I figured I'd have to code something so that our assistant can convert meeting times.*

You don't have to start from nothing, because an official server already covers this. Time is one of the current Model Context Protocol (MCP) reference servers, and it provides time and timezone conversion capabilities. MCP servers let Large Language Models securely access tools and data sources, and Time is the reference server whose subject is clocks and timezones.

The implementation is on GitHub in the `modelcontextprotocol/servers` repository under `src/time`. Like the other reference servers, it also demonstrates core MCP features and SDK usage.